Whether a Zoom Phone endpoint has an OAuth scope without a suffix depends on its group. Most Recordings and SMS endpoints list a plain form, for example `phone:read:call_recording`, next to the suffixed ones. Endpoints under Provider Exchange, Provision Templates, Reports and Routing Rules have no plain form and appear only with `:admin` or `:master` at the end. This split is recorded in the Zoom plugin's granular scopes reference, the file `partner-built/zoom-plugin/skills/oauth/references/granular-scopes.md` in the anthropics/knowledge-work-plugins repository on GitHub.